**`RESOLVE_PROMPT`**

`RESOLVE_PROMPT` is the Python template that the Claude Cookbook knowledge graph guide sends to `claude-sonnet-5-5` for entity resolution, meaning the grouping of name variants into clusters. Entities go inside `<entities>` tags as "- name: description" lines. The template then sets four rules: every input name belongs to exactly one cluster's aliases list, distinct entities get single-element clusters, descriptions guard against merging namesakes, and the canonical name is the most complete, unambiguous form.

```python
RESOLVE_PROMPT = """Below are {entity_type} entities extracted from several documents. Some are different surface forms of the same real-world entity.
<entities>
{entity_list}
</entities>
Cluster them. Each input name must appear in exactly one cluster's aliases list. Entities that are genuinely distinct get their own single-element cluster. Use the descriptions to avoid merging entities that merely share a name. The canonical name should be the most complete, unambiguous form."""
```